A weather-briefing service for sailors uses Claude Models on Google Cloud (Anthropic managed). Its developer wants the company's own key to encrypt the data, but the checklist he was handed says "Organization Admin," and nobody on the team has that title.

On this product nobody needs it. For customer-managed encryption keys (CMEK) with Google Cloud KMS, Claude Models on Google Cloud (Anthropic managed) requires the `roles/claude.admin` IAM role instead of Organization Admin. The developer opens the Claude Console from Google Cloud.

Otherwise the Claude Platform prerequisites apply, including a workspace that retains data, ideally a new one because existing data stays under Anthropic's key. So do the prerequisites tied to no product: CMEK turned on for the organization, the Compliance API on, Anthropic's approval for Access Transparency, the Anthropic organization ID, and the Google Cloud project requirements.